A purchasing lead reads the evidence behind a defect report and spots two things: the steel vendor is named, and one line mentions a job run for a different client. The report is meant for an outside customer.

The root-cause-capa skill in Anthropic's Claude for Manufacturing plugin takes both out of a customer-facing 8D, the problem-solving report a customer receives. Any other customer's name, part, program or order that appears in the evidence is removed. Supplier identity is removed too, because it is often commercially sensitive and sometimes contractually protected. The skill's examples from the D4 evidence:

| Internal | Customer version | Why |
|---|---|---|
| "LOT-77219 from Example Steel" | "the implicated material lot" | Supplier identity |
| "same cell that ran 4402 for Example Medical" | "the same cell" | Another customer |

If dropping the supplier leaves D4 unreadable, the quality owner decides what to do.